One developer on a lab-notebook assistant sees an `input_transformations` array at the start of her streamed Claude responses, while a teammate running nearly the same request never gets it. He has been searching through content blocks and deltas for the missing field.

The difference is a request header. In a Claude Messages API stream, the first event is `message_start`, which contains a `Message` object with empty `content`. When the request sends the `thinking-binding-controls-2026-08-01` beta header, that `Message` object also carries the `input_transformations` array. The teammate needs to add the beta header and read the array from `message_start`.

There is one later place to check. If a server-side fallback happens mid-stream, the final `message_delta` event carries the array again, this time with the entries of the serving model.